The Claude for Financial Advisors repository, `anthropics/claude-for-financial-advisors` on GitHub, is licensed under the Apache License, Version 2.0, and its README links to the LICENSE file. The copyright notice reads "Copyright 2026 Anthropic PBC." The repository holds Anthropic's plugin of ready-to-run workflows that financial advisors use in Claude Cowork.